`risk_detection.serve` is a setting on a self-hosted Claude Managed Agents server, and a value of `false` keeps risk detection out of the console. To fix that, remove the setting from the settings file and apply the change. On Docker Compose, look in `.env` too: if it sets `CMA_RISK_DETECTION__SERVE`, delete that line and follow the Docker Compose restart step. The release is another possible cause, in which case you upgrade the server to one that includes risk detection.